An Exchange Online mailbox is required on every client before a user can work with Claude in Outlook. On Windows and on Mac there is a second requirement, a Microsoft 365 subscription. The supported clients are Outlook on the web, new Outlook on Windows, classic Outlook on Windows and Outlook on Mac. Anthropic states these conditions for Claude for Outlook, its add-in for the inbox and calendar.